**Can the Claude Agent SDK authenticate through our cloud provider?**

*Our teams are spread across AWS, Google Cloud and Azure. I thought an Anthropic API key was the only way in. Are there alternatives?*

There are. Besides `ANTHROPIC_API_KEY`, the Claude Agent SDK supports authentication through third-party API providers. For each one, you set an environment variable and configure that cloud's credentials:

- **Amazon Bedrock:** set `CLAUDE_CODE_USE_BEDROCK=1` and configure AWS credentials.
- **Google Cloud's Agent Platform:** set `CLAUDE_CODE_USE_VERTEX=1` and configure Google Cloud credentials.
- **Microsoft Foundry:** set `CLAUDE_CODE_USE_FOUNDRY=1` and configure Azure credentials.

The Google variable contains `VERTEX`, not the platform's name. Claude Platform on AWS is also supported, through `CLAUDE_CODE_USE_ANTHROPIC_AWS=1` and `ANTHROPIC_AWS_WORKSPACE_ID` plus AWS credentials.